**Can I hand the whole stream to the accumulator at once?**

*Someone expecting a one-liner:* I pictured giving my Claude stream to `MessageAccumulator` and receiving a message back. How does it really work in the Anthropic PHP SDK?

*Answer:* You drive it through three instance methods. Inside the `foreach`, `accumulate($event)` receives each event individually. After the loop, `isComplete()` reveals whether the stream ended early. Last, `message()` returns the assembled message.

```php
$accumulator = MessageAccumulator::forMessages();
foreach ($stream as $event) {
    $accumulator->accumulate($event);   // 1: every event
}
if (!$accumulator->isComplete()) {      // 2: after the loop
    throw new RuntimeException('The stream ended early');
}
$message = $accumulator->message();     // 3: the result
```

`forMessages()` suits `$client->messages`; use `forBetaMessages()` when streaming from `$client->beta->messages`.